A car-maintenance logbook has a mechanic with two profiles, one personal and one for his garage. While adding the logbook's connector, he clicks **Continue with Claude**, and the email address from his Claude identity matches the personal profile. The developer's first draft attached the identity to whichever profile he opened next.

Sign-up from a connector (signing in with Claude, in beta) is stricter when an email match requires a login first. The authorization server keeps Claude's request, meaning the saved authorization request asking for account access, and asks for a new login.

If the mechanic logs in to the matched personal profile, the server links it and continues at the permission screen, the page where he allows an OAuth client such as Claude. If he logs in to the garage profile, which is another account, the server doesn't link it.